To unblock a teammate whose one-to-one DMs with Claude are refused in Slack, a Claude Tag admin opens `claude.ai/admin-settings/members`, the **Members** page, and gives that person a qualifying seat. That is a seat including Claude Code, or Cowork access on a **Standard** or usage-based **Chat** seat if the organization is on Enterprise. Afterward the teammate returns to the existing DM thread and mentions Claude there. This is the fix for the reply that begins "Your Claude account is connected, but it doesn't have access in this organization yet."